**After we update Claude Desktop on 3P, will our scheduled tasks keep uploading reports to our MCP server overnight?**

Not until each task's user approves. From Claude Desktop 19.56994.0, a scheduled task that runs on its own exchanges no files with a managed MCP server (a connector your organization deploys to users' devices) before its user has given approval. Sending files and saving files are approved separately, so approving an upload doesn't cover a download. Files that a tool returns inside its own result, such as a Gmail attachment or a Google Drive download, are the exception. Tasks created before the update follow the same rule, so warn their users before you roll out the new version. How a user approves depends on your `mcpScheduledTaskApprovalLifetimeDays` value.